**Claude Sonnet 5.5: cache reads halved on October 7, 2026**

Claude Sonnet 5.5 received a price cut on prompt cache reads on October 7, 2026.

| | Before | After |
|---|---|---|
| USD per million tokens | $0.20 | $0.10 |
| Multiple of base input price | 0.1x | 0.05x |

Cache writes kept their price, and so did everything else. These numbers describe Claude Sonnet 5.5. Cache read pricing differs by model, so check the figure for each model separately.